A developer who maintains a real-estate listing site treats "remove it and add it back" as a harmless reset. She is about to apply that habit to an attestation on the Security posture page in claude.ai.

Clearing an attestation there has three costs:

* It deletes the attestation's comment, including a comment that she cannot see, and this cannot be undone.
* It ends an attestation that is still in effect.
* Afterward, the page does not always offer a way to attest on the control again.

The third cost can break the "add it back" half of her plan. If a refused save over a comment prompted the idea, she should take the first step for that message: contact the Anthropic account team when the organization cannot see the comment, or reload when a comment could not be loaded.